**Q: New to this. When I finish adjusting a design playground and hit copy, what sort of text should I expect, a list of values?**

Expect something closer to a brief for a developer. The playground skill's design-playground template (Playground plugin, anthropics/claude-plugins-official) tells Claude to frame the prompt output as a direction to a developer, not a spec sheet. Its sample reads:

> "Update the card to feel soft and elevated: 12px border-radius, 24px horizontal padding, a medium box-shadow (0 4px 12px rgba(0,0,0,0.1)). On hover, lift it with translateY(-1px) and deepen the shadow slightly."

The sample opens with the intended feel, "soft and elevated", backs it with concrete values for border-radius, padding and box-shadow, and ends with the hover behavior.